Hannah is ticking off the last tests before moving forty developers onto a company-run relay for Claude Code. Ordinary messages work. A team lead asks her to make sure that every mode his team switches on still works after the move, and names fast mode.

Checking it is part of verifying an LLM gateway rollout, where a gateway forwards Claude Code requests to a model provider. The step applies only if the organization uses fast mode. On a developer machine, not the gateway host, Hannah starts `claude` and runs:

```text
/fast
```

She then reads what the command reports. If it says that fast mode is unavailable or disabled, she notes the exact message and looks up its fix in the Claude Code guidance on using fast mode behind proxies and LLM gateways. She finishes by checking the gateway's logs for the message she sent.